**Do I have to bump a version number by hand whenever I change a Claude Managed Agents agent with the Anthropic Terraform provider?**

No. Every change to an agent publishes a new version, and the `version` attribute of `anthropic_beta_agent` (a type that calls a beta API) reports which one you're on. The number is 1 at first, and it increases with each apply that changes the agent.

Other parts of your configuration can read the attribute. This entry in a multiagent list, for example, tracks an agent called `researcher`, so an apply that changes the researcher updates the list too:

```hcl
{ agent = { id = anthropic_beta_agent.researcher.id, version = anthropic_beta_agent.researcher.version } }
```